**Three clients, three different answers about a join link**

An IT consultant, Priya, sets up Claude for three clients and wants to give each a URL that employees can use to join. It works right away for the first client, is switched off for the second, and isn't offered to the third.

The feature is the invite link, and its availability depends on the plan and on single sign-on (SSO):

- **Claude Team plans:** invite links are enabled by default for new organizations, which explains the first client.
- **Claude Enterprise plans without SSO:** invite links are disabled by default. An admin at the second client can enable them in Organization settings > Organization and access.
- **SSO organizations:** invite links are not available. The third client's member provisioning is managed through its Identity Provider, so Priya should set up access there.